**Decision guide: bundling a script in an Agent Skill, and running or reading it**

An Agent Skill gives Claude instructions in `SKILL.md` and can also carry executable scripts. Two decisions follow for an author whose Skill involves code.

**Is a pre-made script worth including when Claude could write one?** Yes, a utility script still has four advantages. It is more reliable than generated code. It saves tokens, because the code need not be in context. It saves time, because no generation step occurs. It also keeps results consistent from one use to the next.

**Should the script be executed or read?** The instructions must say which, and the wording differs:

| Intent | When it fits | Sample wording |
|---|---|---|
| Run it | The most common case | "Run `analyze_form.py` to extract fields" |
| Read it as reference | Complex logic | "See `analyze_form.py` for the field extraction algorithm" |

Execution is the preferred choice for most utility scripts, as it is both more reliable and more efficient.

A PDF Skill shows why running is economical. Its instruction file `pdf/forms.md` directs Claude, for PDFs with fillable fields, to run this command from that file's directory:

```bash
python ./extract_fields.py <input.pdf> <fields.json>
```

The relative path `./extract_fields.py` points to `pdf/extract_fields.py`. Claude can execute that script without its source code being loaded into the context window, the space that the Skill shares with the system prompt and conversation history.